**Q: I queried a day in February and a project shows as `archived`, though we were using it then. Some names are null too. Bad data?**

Neither is an error. In the Get Project Usage response (`GET /v1/organizations/analytics/projects`, Claude API beta, Claude Enterprise plan, `read:analytics` key), `project_status` shows the project's state now, not on the requested day. It is `active` or `archived`, or null when the project is deleted or can't be resolved. More values may be added, so let your code tolerate unknown ones.

`project_name` is the name a member gave the project. It's null when the project has no name, is private, is deleted or can't be resolved. Every row still has `project_id`, the tagged identifier (`chan_...`).